Prompt caching read prices on Claude Platform are a percentage of a model's base input price, and the percentage depends on the model.

| Cache read price | Models |
| :---- | :---- |
| 2.5% | Claude Fable 5.2, Claude Mythos 5.2, Claude Fable 5.1, Claude Mythos 5.1 |
| 5% | Claude Opus 5.6, Claude Opus 5.5, Claude Sonnet 5.6, Claude Sonnet 5.5 |
| 10% | Other models, such as Claude Opus 4.5 |

No single cache read figure holds across all Claude models.